In a slide-deck builder, users watch a chart's data fill in while Claude Opus 4.7 writes the arguments to a chart-drawing function. The developer marked that function `strict: true` and wrote the live preview around some notes found in Anthropic's streaming guidance.

Those notes need a version check. Setting `strict: true` turns on strict tool use, which shares the grammar pipeline of structured outputs on the Claude API. Both the streaming messages guidance and the fine-grained tool streaming guidance include notes on strict tool inputs, and in both places the notes describe only models later than Claude 5.5.

Claude Opus 4.7 falls among the earlier models: Claude Mythos Preview and everything numbered 5.5 or lower. The preview shouldn't rely on those notes for this model. The strict tool use warning about when to run tool calls still applies, since it covers all models.